**Live text plus a token total: can one request give me both?**

*Beginner here. My little command-line chat should print Claude's words as they come and then a footer with the output tokens. Is that two calls?*

One call covers it. With the Claude API Python SDK, open `client.messages.stream(...)` in a `with` block and loop over `stream.text_stream`, which yields the text as it arrives. After the loop, still inside the block, call `stream.get_final_message()` and read the count from `usage.output_tokens`.

```python
with client.messages.stream(
    model="claude-opus-5-6",
    max_tokens=64000,
    messages=[{"role": "user", "content": "Hello"}]
) as stream:
    for text in stream.text_stream:
        print(text, end="", flush=True)

    final_message = stream.get_final_message()
    print(final_message.usage.output_tokens)
```

The `flush=True` argument makes each piece of text show immediately.